Back from a month of leave, an insurance analyst named Femi opens Claude Code and sees:

```text
API Error: 400 Claude Code 2.1.285 or later is required for your organization. You're on 2.1.240. Run 'claude update', or update the Claude desktop app, to continue. If your IT team manages updates, ask them for 2.1.285 or later.
```

A coworker suggests picking another model, but that workaround belongs to the per-model wording of the `claude_code_version_too_old` error. Femi's message is the organization-wide wording, and Claude Code must be updated before he continues. He updates it, or asks IT to if they manage updates, and then starts a new session.

An old team note quotes `Claude Code ... is older than the minimum version required by your organization's policy`. That is an earlier wording of the same organization-wide error, and the fix is identical.